**Q: Planning an upgrade from `claude-opus-5` to `claude-opus-5-6`. Will the SDK's refusal fallback still cover us, and what else is on its list?**

Both IDs are listed as supported. Client-side fallback is the beta SDK middleware that retries a refused request on another model, and its supported models number twelve across five families:

- Opus: `claude-opus-5`, `claude-opus-5-5`, `claude-opus-5-6`
- Sonnet: `claude-sonnet-5-5`, `claude-sonnet-5-6`
- Haiku: `claude-haiku-5-5`
- Fable: `claude-fable-5`, `claude-fable-5-1`, `claude-fable-5-2`
- Mythos: `claude-mythos-5`, `claude-mythos-5-1`, `claude-mythos-5-2`

Your current model and your target are both in the Opus row. The feature works on the Messages API only, through the SDK's beta Messages methods.